Claude Fable 5, Claude Sonnet 4.6, and Claude Haiku 4.5 are the three models outside the Opus family that support service tiers through the Messages API on the Claude API. Service tiers, now legacy, consist of Priority Tier, Standard, and Batch. A request to any of these three models reaches Priority Tier only if the organization already has a commitment, which is tied to a specific model version and is no longer sold.